**Q: I've run enough long-lived infrastructure to worry about drift. If openshell-policy checks a sandbox's policy only at creation, a later edit would slip through. Does it recheck when a sandbox is reused?**

Yes. The `openshell-policy` quickstart in anthropics/claude-quickstarts gives no NVIDIA OpenShell sandbox a worker until its policy is proved to allow nothing beyond the ceiling, the signed file capping that agent kind's network access. The proof happens at three points. The starting policy file is proved before the sandbox is made. What the gateway made of that file is proved after the sandbox is created. What the policy has become is proved again each time the sandbox is reused. CI runs the same proof on every policy change as well.